`render.render(state)` is the call that produces a hillclimb report from a state dict, and it can be invoked directly. This is the route for eval data that is not laid out like `.claude/hillclimb/<flow>/`. The developer writes a function that reads the existing data and returns a dict matching the hillclimb state schema (v2), then passes that dict to the renderer:

```
render.render(state)
```

The `build-report.mjs` script contains this step as a one-liner. A minimal state with just `metrics`, `variants` and `examples` renders fine.